`error.details.error_code` is the response body field where the Claude API's beta Update Google-Managed Project Data Controls endpoint reports its own error codes. Among them, `cmek_not_approved`, `storage_not_approved`, `key_profile_mismatch` and `organization_not_eligible` come with HTTP status 400. `sandbox_egress_restricted` comes with status 403, and `authorization_check_unavailable` comes with status 503. The endpoint can return the Claude API's general HTTP errors as well.